**Same path checks however a copy or move command is written**

Claude Code runs path checks on the `cp` and `mv` commands, and since version 2.1.321 those checks no longer depend on the command being typed by its short name. Writing out the location of the program leads to identical checks. The changelog describes these as `cp` and `mv` "spelled by a path" and gives `/bin/cp` as its example.